**Controls over tool calls and output format**

Claude Models on Google Cloud (Anthropic managed), Anthropic's Claude API reached through a Google Cloud project, supports several Messages API features that govern tool calling and output. For tool calls there are forced tool use, parallel tool use and programmatic tool calling. Structured outputs come with strict tool use, and message streaming comes with fine-grained tool streaming. Mid-conversation system messages are supported without a beta label, while two related features, mid-conversation tool changes and turn-scoped system messages, are in beta.